**To disable `get_weather` in my Python app I delete it from `tools`, which kills caching. What should the call look like instead?**

Leave it declared and withdraw it by name. Mid-conversation tool changes (beta) do this with a `tool_removal` block in a system message after the user turn:

```python
client = anthropic.Anthropic()

response = client.beta.messages.create(
    model="claude-opus-5-6",
    max_tokens=1024,
    betas=["inline-tools-2026-09-15"],
    tools=[{
        "name": "get_weather",
        "description": "Get the current weather for a location.",
        "input_schema": {
            "type": "object",
            "properties": {"location": {"type": "string", "description": "City name"}},
            "required": ["location"],
        },
    }],
    messages=[
        {"role": "user", "content": "Say OK."},
        {"role": "system", "content": [{
            "type": "tool_removal",
            "tool": {"type": "tool_reference", "name": "get_weather"},
        }]},
    ],
)
```

Since `tools` is untouched, earlier turns stay byte-identical and the prompt cache still hits. On Amazon Bedrock or Google-managed Claude Models on Google Cloud, the header is `mid-conversation-tool-changes-2026-07-01`.